**Finding out which outcome measures are standard before choosing one**

Choosing a primary endpoint for a new study is easier when the protocol team knows what similar trials measured. A writer preparing a late-stage diabetes protocol can put the question to Claude in plain language: "What are the most common primary endpoints used in Phase 3 diabetes trials?" Stating the disease and the phase focuses the comparison on relevant precedent studies. The data comes from the NIH/NLM registry of over 500,000 studies, and the feature that gives Claude access to it is the ClinicalTrials.gov connector, a remote connector.